Personally identifiable information, abbreviated PII, should by default be stripped from the responses of a Claude customer support chatbot. The exception has two parts, and both must hold: the PII is explicitly required, and it is authorized. If only one condition is met, the PII comes out of the response. This removal is one of the additional steps recommended for strengthening the guardrails of a deployed chatbot.